**Three questions behind a Claude invoice: who bills, which discount, and what terms**

Published prices describe the default case for the Claude API. A team pays for its actual usage each month, in USD, and can settle by credit card or through invoicing. Three questions show when a workload departs from that default.

*Who issues the bill?* Claude Managed Agents, which charges for tokens and session runtime, is not available on partner-operated cloud platforms, with one exception. Amazon Bedrock offers it, and there AWS bills the sessions. Anthropic's published Managed Agents rates, including $0.08 per session-hour, do not apply to Bedrock sessions.

*Which discount fits the shape of the work?* The Batch API lowers costs for tasks that are not time-sensitive, such as tagging an archive of product descriptions. A Managed Agents session cannot claim that discount. Sessions are stateful and interactive, so no batch mode exists for them, even when nobody is in a hurry for the result. A publisher with both an archive to tag and a live editing agent would apply the Batch API discount only to the archive job.

*Have different terms been arranged?* Enterprise customers with specific needs can discuss four things with Anthropic: custom rate limits, volume discounts, dedicated support, and custom terms. The discussion starts with an email to sales@anthropic.com or a request to sales from the Claude Console. Until then, the publisher budgets its direct Claude API usage at the published model prices.